The rules, roles, grants and labels defined by `customer-bucket-setup-gcs.tf` should be neither edited nor removed once the file has built a Google Cloud bucket for Enterprise Frontier Safeguards (beta) customer-owned storage. The `prevent_destroy` setting also stays in the file. On a grant, avoid both `terraform taint` and `terraform apply -replace=...`. Breaking any of these can lose data or end Anthropic's access to the bucket.